**Q: I'm used to environment variables beating config files. Why doesn't `ANTHROPIC_WORKSPACE_ID` override the workspace in my Anthropic profile?**

Once the Anthropic SDK loads a profile (a named configuration file at `<config_dir>/configs/<name>.json`, often holding Workload Identity Federation settings), the relationship runs the other way. A field that the profile sets explicitly keeps its value. Environment variables supply only the fields that the profile leaves out.

So `ANTHROPIC_WORKSPACE_ID` fills `workspace_id` only when the active profile has no value for it. If your profile names a workspace, that one is used whatever the variable says. To let the SDK take the workspace from the environment, omit `workspace_id` from the profile. To keep it in the file, edit the profile's value.